# How to run the Claude Agent SDK research agent once in Docker

These steps run the research agent from Anthropic's claude-cookbooks repository in ephemeral mode, the serverless path of the Tier 1 Local Docker setup. Ephemeral means that a single process answers a single prompt and then exits. It is a good fit for batch processing, one-off analysis and similar job-shaped work where there is no conversation to pick up later.

**Step 1. Build the image.** Change into `claude_agent_sdk/` and run the build from there. The `-f` flag points at `hosting/Dockerfile`, and `-t` names the image `research-agent`.

```bash
cd claude_agent_sdk/
docker build -f hosting/Dockerfile -t research-agent .
```

**Step 2. Run one prompt.** Two environment variables go into the container: `ANTHROPIC_API_KEY` carries the API key, taken here from the shell's variable of the same name, and `PROMPT` carries the question.

```bash
docker run --rm \
  -e ANTHROPIC_API_KEY="$ANTHROPIC_API_KEY" \
  -e PROMPT="What is the Claude Agent SDK?" \
  research-agent
```

To ask something else, replace the value of `PROMPT` and run the command again as a new process.

**What the image contains.** The agent comes from the notebook `00_The_one_liner_research_agent.ipynb`. The repository's `claude_agent_sdk/hosting` directory deploys it through local Docker, Modal and Kubernetes, and Local Docker is Tier 1 of those three. All three tiers share the same agent, container image and HTTP interface.